API tracing, the OpenTelemetry tracing option set up in the Claude Console or with the Admin API, is supported on three platforms: the Claude API, Claude Platform on AWS, and Claude Models on Google Cloud (Anthropic managed). The same three platforms apply when API tracing is used together with SDK tracing, the option set up in code with the Anthropic SDK.